A backend developer's company runs its agents through AWS, and she wants to follow a running agent session from her terminal, the way she does for sessions outside AWS.

The Anthropic CLI, `ant`, covers this. Version 2.15.0, released 2026-12-01, added support for Claude Managed Agents on Amazon Bedrock. The same release added the beta command `ant beta:bedrock:sessions connect`, which attaches to a session on Amazon Bedrock. It has the same flags and views as `ant beta:sessions connect`, so what she knows from that command carries over.

The `beta:bedrock:*` commands require a region. She supplies it with the `--bedrock-region` flag or with the `ANTHROPIC_BEDROCK_REGION` environment variable before she connects. A copy of `ant` older than 2.15.0 predates the command and needs an upgrade.